Two identical versions can appear on a plugin in Claude Platform's Plugins API even when you checked before retrying. It happens when you found none of your own among the versions newer than the `latest_version_id` you had recorded, uploaded again, and the first attempt turned out to be stored too. Resending is still the prescribed step when no newer version is yours. When one is yours, continue with that version and do not repeat the Create a version request.